`message.usage` is where the Anthropic Ruby SDK reports what Claude API prompt caching did for a request. Two of its fields serve to verify cache hits: `cache_creation_input_tokens` for cache creation and `cache_read_input_tokens` for cache reads. Both are read from the message that `client.messages.create` returns.

```ruby
message = client.messages.create(
  model: :"claude-opus-5-6",
  max_tokens: 16000,
  system_: [
    { type: "text", text: long_system_prompt, cache_control: { type: "ephemeral" } }
  ],
  messages: [{ role: "user", content: "Summarize the key points" }]
)

puts message.usage.cache_creation_input_tokens
puts message.usage.cache_read_input_tokens
```